**Decision guide: what changes from one cease-and-desist letter to the next**

The cease-desist skill, part of the ip-legal plugin in Anthropic's claude-for-legal repository, varies a draft according to four questions.

**Which right is asserted?**

| Right | What the letter states |
|---|---|
| Trademark | Registration number, class, first-use date, registration status |
| Copyright | Registration number, title, year, work description |
| Common law | First-use date, geographic scope, evidence of acquired distinctiveness |

**Which enforcement posture applies?** The posture is the stance recorded in the user's practice profile, and the consequence language follows it.

| Posture | Consequence language |
|---|---|
| Aggressive | Threatens specific relief: injunction, statutory damages under 15 U.S.C. §1117 / 17 U.S.C. §504, attorneys' fees |
| Measured | "we reserve all rights" |
| Conservative | "we'd like to discuss before considering further steps" |

**Where is the matter?** For US matters, Claude is told to watch for three hooks: Anti-Cybersquatting (15 U.S.C. §1125(d)) in domain matters, §43(a) for unregistered marks, and §504(c) for pre-registration timing. Outside the US, the instruction is to flag the forum and note that the draft may need foreign associate review.

**Where did each citation come from?** The legal basis draws, as applicable, on Lanham Act §32, §43(a), 17 U.S.C. §501, state UCL or contract provisions. If the user supplied a cite or a research tool returned it, it can go into the draft. Otherwise it remains a placeholder such as `[CITE: Lanham Act §32, 15 U.S.C. §1114]`. Each citation carries a tag naming its origin, `[Westlaw]`, `[user provided]`, `[model knowledge — verify]` or `[web search — verify]`, and the skill says the tags are never to be stripped.